A developer at a media company keeps rewording his system prompt so that his agent will check back on transcription jobs. His Model Context Protocol (MCP) server has one tool to start a job, one to report status, and one to return the result, and every check is left to the agent.

SEP-1686, the tasks proposal created on 2025-10-20, argued against this arrangement. Tools are generally expected to be orchestrated by an agent, and agent-driven polling is unnecessarily expensive and inconsistent. It relies on prompt engineering to make the agent poll at all, and the application cannot know whether the agent will follow the server's specific contract. Tasks supply a task ID for querying state and results on supporting servers. They were experimental in the `2025-11-25` specification; the draft specification places them in the `io.modelcontextprotocol/tasks` extension (SEP-2663).